**Why `email_hash` and `name_hash` come back as null**

Seeing `"email_hash": null` and `"name_hash": null` after registering an end customer on the Claude API means the platform did not send those values. Unsent customer details keep their keys in the response and read `null` until the platform supplies them, so code should test for `null` rather than for a missing key. This is how `external_user_details` behaves in a Create User Profile (`POST /v1/user_profiles`) response, except under the legacy beta headers `user-profiles-2026-03-24` and `user-profiles-2026-08-18`, which leave the object out.